Desktop isolation is the first safety measure for the Anthropic Python SDK's beta computer toolset, `computer_toolset_20260801`, and it applies before a driver runs against anything but a throwaway machine. Run the desktop in one container or VM per session. Give it no credentials and no host mounts, and allow egress only to the hosts the task needs. The model loop, the toolset and the API key belong outside that container or VM.